A software engineer at a software company does core work, while an IT contractor at a law firm does work that is more peripheral to the business. That pair of examples accompanies one of four intake questions about the nature of a proposed worker's job. The other three ask about the person's day-to-day activity, about whether the job is a defined project with a clear end or ongoing and indefinite, and about how specialized the skill is. All four come from the worker-classification skill in Anthropic's employment-legal plugin, which has Claude ask them before running any classification test.